**Q: What does `Not among the sites that Claude allows this connector to show` mean? I get it in the console when my MCP App opens with an empty iframe.**

When that text appears in the console line that starts with `[mcp-ext-apps-host]` and names `frameDomains`, and you're testing as a custom connector (one that a user adds to Claude by URL), it has two possible explanations. Embedded sites may not be available for custom connectors where the view, your app's rendered UI, opened. Claude offers them to a limited set of organizations, and not in every conversation. Alternatively, the connector doesn't count as custom for embedded sites.

Where the feature is available but the origins weren't allowed or failed Claude's check, the line instead reads `was opened without the sites its resource declares`.